**Is `client.Beta.Files` in our C# app still fine for getting off the old Files API beta header, or must we rename it?**

It depends on your SDK release. Earlier releases send `files-api-2025-04-14` from the beta namespace even when you pass no beta names, so you'd stay on the beta shapes. In C#, the beta namespace stops sending it from 12.44.0. Switching to the stable namespace is the standard migration step for Claude's Files API: `client.Files` replaces `client.Beta.Files` in C# and Go. Python, TypeScript and Ruby move from `client.beta.files` to `client.files`, Java and Rust from `client.beta().files()` to `client.files()`, and PHP from `$client->beta->files` to `$client->files`. Keep the beta namespace only on a release that no longer sends the header.